A quality engineer at a machine shop is listing where a suspect batch of brackets currently sits. Parts are on the shop floor and in the warehouse, and none are on a truck, so she considers leaving the shipping line out.

In the claude-for-manufacturing plugin, she has to keep it. The nonconformance report (NCR) contract, version 4, defines the record that the `ncr-writeup` skill emits and the `root-cause-capa` skill consumes. Its `containment` field records where the parts physically are. It is a list with one entry per location, ordered by urgency, and all five location types must be addressed, including those with a zero quantity.

The reason is how a gap gets read: an omitted location comes across as "no parts there" rather than "not checked." She therefore writes an `in_transit` entry with `qty: 0`.